Each Monday, a developer at a music licensing service signs in as an admin on her laptop, prints an access token, and pastes it into a scheduled job that maintains the company's Claude federation issuers. The job starts returning 401 once the token expires.

The interactive route through `ant auth login` is built for a person at a shell. The token it exports to `ANTHROPIC_AUTH_TOKEN` is short-lived, and nothing renews it there. Swapping in a key won't help, because the Admin API's federation-issuer endpoints accept only an access token with the `org:admin` scope.

For CI and other non-interactive workloads, Claude Platform's approach is to mint the `org:admin` token with Workload Identity Federation (WIF) instead of logging in interactively. The job sends the minted token in the `authorization: Bearer` header. The WIF reference covers, under permission boundaries, the role that a service account needs.